Voice Attributes Detail, in the guideline template of Tribe AI's Brand Voice plugin for Claude Cowork, expands each "We Are" attribute (a quality the brand's voice claims) into five fields. "What it means" gives a detailed description. "How it shows up" names specific behaviors in content. "What to avoid" expands the matching "We Are Not" counterpart. "Evidence" holds a quote or pattern with a citation. "Confidence" is High, Medium or Low. The block is repeated for every attribute.